**Surprise helpers in the crossword builder's logs**

Logs from a crossword construction tool show something odd. Claude Sonnet 5.5, running at `max` effort, fixed a grid export bug early in the session. It then started several subagents, which are helper agents supplied by the developer's harness, to look over its work, and it corrected nearby issues it had noticed.

This is how Claude Sonnet 5.5 can behave at `xhigh` and `max`, where it's especially thorough. After completing a task, it can begin its own rounds of review and verification, sometimes with subagents if the harness provides them, and it can make related fixes. All of that takes more time and tokens.

An export bug is routine work, and routine work should run at `high` effort or below, where this behavior is rare.